Hana is building an archiving tool for a documentary team, and she would like a single kind of request that fetches both raw footage files and converted copies of Google Docs, even if the answer is not immediate.

The Google Drive API v3 has a newer call that fits: `POST /files/{fileId}/download`. It is a long-running-operation download, meaning that it returns an `Operation` which the caller polls. It works for blobs (binary files) and for exporting Google Workspace files, and its parameters are `mimeType` and `revisionId`.

```
POST /files/{fileId}/download
```

The reference in the google-drive-api skill, part of the google-drive plugin in anthropics/claude-tag-plugins, adds a recommendation. For synchronous downloads it says to prefer `?alt=media` on `GET /files/{fileId}`, or `GET /files/{fileId}/export`. Hana would use those wherever her tool needs the content straight back without polling.